**Q: I thought any native library needed a C++/CLI wrapper before C# could call it. Mine is plain C. Do I still have to write one?**

You don't. According to the Zoom plugin's UI Integration Guide for Zoom Video SDK Windows, a C library used from a C# app calls for P/Invoke, which is simpler and needs no wrapper. The guide matches the interop technique to the kind of library. A native C++ library used from C# gets a C++/CLI wrapper, which is the Zoom Video SDK's situation. A COM library used from C# gets COM Interop. In the opposite direction, where a C++ app uses a .NET library, the guide names Reverse P/Invoke or COM.